**`inline_agents` set to `disabled`: effect and requirement**

`inline_agents` with the value `{"type": "disabled"}` limits `subagents`, `workflows`, or both to their listed agents in Claude Managed Agents (beta):

```json
{
  "subagents": {
    "type": "enabled",
    "inline_agents": { "type": "disabled" },
    "predefined_agents": ["agent_01J8XkN5uT3vHpLqRfWdY2", { "type": "self" }]
  }
}
```

The same setting's `predefined_agents` must then hold at least one agent, or the request fails with a 400 error. For an update, the server evaluates the settings as they stand afterward. The enclosing `multiagent_20261001` type is not available on Amazon Bedrock.